**I have a pile of local branches left over from merged work, and their remote copies were deleted ages ago. Does the commit-commands plugin have anything that clears those out?**

It does. The `clean_gone` command, defined in `plugins/commit-commands/commands/clean_gone.md` in the GitHub repository anthropics/claude-plugins-official, is written for this job. It cleans up every git branch marked as [gone], which is the status of a branch that has been deleted on the remote but still exists locally. The cleanup also covers worktrees: when a [gone] branch has an associated worktree, the command removes it as well. The command's description reads: "Cleans up all git branches marked as [gone] (branches that have been deleted on the remote but still exist locally), including removing associated worktrees."